**Q: Can Claude push campaigns live in Eulerian, or help when a deployment throws errors? What are the tools called?**

A: Activation is one of the areas covered by the Eulerian Marketing Platform MCP, the integration that connects Claude to a Eulerian Technologies account. Its Claude marketplace listing says that Claude can deploy and monitor server-to-server (S2S) and tag management system (TMS) activations, clone and estimate campaigns, and troubleshoot activation errors. The listed activation tools include:

- S2S: `mcp_activation_s2s`, `mcp_activation_s2s_estimate`, `mcp_activation_s2s_order`
- TMS: `mcp_activation_tms`, `mcp_activation_tms_estimate`, `mcp_activation_tms_order`
- Errors: `mcp_activation_runtimeerror`

The S2S and TMS names run in parallel, each with a base tool, an `_estimate` tool and an `_order` tool.